**Adding my own `$.something` to the Claude Code mods API**

*Is there a way for my mod to put its own group of methods on `$`?*

Yes. Such a group is called a namespace, and a Claude Code mod adds one to the mods API (`$`) by returning it from an `engine.create` hook inside the mod's `register` function. The following hook makes `$.greeter.hello` available:

```javascript
on('engine.create', async ($, e, next) => {
  const api = await next(e)
  return { ...api, greeter: { hello: async ({ name }) => 'Hello, ' + name } }
})
```

The hook awaits `next(e)`, spreads that result into the object it returns, and adds the `greeter` key holding the `hello` method. Mods call for Claude Code v2.1.287 or later.